An IP assignment may need additional signatures later in order to be perfected. A contract can address this by having the counterparty agree in advance to sign whatever else is needed. That commitment is the further assurances clause, and Claude is told to look for it during the assignment gap check of `ip-clause-review`, a skill in Anthropic's claude-for-legal `ip-legal` plugin.